# Decision guide: keep the fallback credit token or drop it?

Fallback credit is a beta feature of Claude Platform, enabled with the header `fallback-credit-2026-07-01`, for supported models such as `claude-opus-5-5` and `claude-sonnet-5-6`. A refusal can include a credit token. Sending that token with a retry on another model gets the retry billed at cache read prices, which spares a second charge for caching the conversation. These questions decide what to send next.

**Did the refusal include a token?** Look at `stop_details.fallback_credit_token`. Without a token, the attempts that redeem credit cannot be built.

**Who sends the retry?** On Amazon Bedrock and on Claude Models on Google Cloud (Google managed), workspaces do not exist, and the token is bound to your caller identity. Redeem it as that same caller.

**Was the error a 529 saying redemption is temporarily unavailable?** Keep the token and keep the request as it is. The error does not use up the token, and the SDK handles the retry.

**Was the error a 400?** Step down one level. In Python, catch `anthropic.BadRequestError`. A rejected continuation of the partial response is followed by the original request, still carrying the token.

**Was that attempt rejected with a 400 as well?** The remaining option is the original request with no token. Choosing it gives up the credit, so the normal price applies.

**Does the refused response contain `server_tool_use` or `mcp_tool_use` blocks?** If so, do not drop the token automatically, because a tokenless request repeats those tool runs. Let the error reach application code, which can show the cost or ask before running them again.